**Trace URL is null on a telemetry destination in the Anthropic Terraform provider. Where do the traces go?**

They go to the destination's base URL plus `/v1/traces`. The `anthropic_beta_telemetry_destinations` data source has two attributes named `endpoint_url`, at different levels:

- `items.endpoint_url` is the base URL of the destination's OTLP/HTTP endpoint, exactly as registered.
- `items.traces.endpoint_url` is the full URL that the API posts traces to, exactly as registered, or `null` if the destination doesn't have one.

When `items.traces.endpoint_url` is `null`, the API posts traces to the destination's own `endpoint_url` with `/v1/traces` appended. When it is set, the API posts traces to that full URL and does not append the path.